**Q: I want my own interface on top of our regular Zoom meetings. I assume the Zoom plugin's video-sdk/web skill is the one for that, since it's about custom video?**

No, that job belongs to a different skill. The `video-sdk/web` skill in the partner-built Zoom plugin for Claude, found in Anthropic's knowledge-work-plugins repository, covers custom video sessions built with the Zoom Video SDK for Web. It does not cover embedded Zoom meetings.

When a user wants a custom UI for a real Zoom meeting, the skill tells Claude to route to the Meeting SDK web component-view skill, at `meeting-sdk/web/component-view/SKILL.md`. Your case involves actual Zoom meetings, so the component-view skill is where Claude is directed to go.